**We keep stalling because no one knows which calls are theirs or when they're due. Is there anything in the Anthropic and Accenture guide for that?**

The guide "Deploying AI from pilot to production," which Anthropic wrote with Accenture for CIOs and technical leaders, includes a transition blueprint. According to Anthropic's September 14, 2026 article introducing the guide, the blueprint lays out three things: what to decide, when to decide it, and who needs to own each decision. It accompanies the guide's seven considerations, which are to be settled in chronological order before the pilot begins, during the pilot phase, and in production.